The MCP Transports Working Group, which evolves transport bindings for the Model Context Protocol, lists several exclusions in its charter. Domain-specific extensions are out of scope, as are product or business concerns tied to a specific implementation. SDK APIs and implementation details unrelated to transports are excluded too. The group still coordinates with the SDK WG on transport changes, which official SDKs implement.